**Q: Half our stops get logged as "Other." I assume the Claude for Manufacturing morning report treats that as messy data to tidy up before it ranks downtime?**

No. The daily-production-report skill in Anthropic's Claude for Manufacturing plugin, which produces the morning production report, takes a different position on reason codes. When those codes are inconsistent or heavily "Other," the skill instructs Claude to report the coverage problem. In the skill's words, "That is a finding of its own, not a data-cleaning task." With half your stops coded "Other," the weak coverage itself is something the report should state as a finding.